Reviewing which requests reached Claude without a verdict from your AI security server is possible only for periods when Inference hooks (Claude Enterprise) ran with **Enforce verdicts** on and **Mode** set to **Allow the request**. Failures under **Shadow mode** or **Block the request** are not logged one by one. Those uninspected-request records sit alongside denials, settings changes and circuit breaker trips (the last needing the Compliance API enabled) in the feature's audit trail, the organization's Activity Feed.